**Q: What did Claude Fable actually change for Jane Street's research work?**

Anthropic's Jane Street case study reports two effects. Claude Fable enabled the trading firm's agents to take on longer, multi-step tasks, and it cut the time it takes to run experiments and test new financial tools. The case study ties the time savings to Jane Street's business, since the firm's edge depends on research speed. As an illustration, it describes a researcher who used Claude Fable to refactor a large Python application he had built and then migrated the codebase to a more robust language in about a week.